### `stop_reason` sits in the middle of the mirroring sequence

`message.stop_reason` is checked third when mirroring a stream yielded by the beta tool runner in the Claude API's Python SDK. Mirroring means copying each turn into a history that can seed a new runner. First comes `stream.get_final_message()`, then the assistant turn is appended, then the stop reason is examined. Only a turn that continues gets `runner.generate_tool_call_response()` appended.

```python
for stream in runner:
    message = stream.get_final_message()
    history.append({"role": "assistant", "content": message.content})
    if message.stop_reason not in ("tool_use", "pause_turn"):
        break
    tool_turn = runner.generate_tool_call_response()
    if tool_turn is not None:
        history.append(tool_turn)
```